**Q: My employer just invited me to their Claude Enterprise organization. I've built up a lot in my personal account. Do I need to export it all and re-upload it?**

You don't need an export for this. Someone joining a Claude Team or Enterprise organization can bring much of their work directly into the organization's workspace.

Two limits apply. First, the move is possible only when you use the same email address for your personal account and for the organization. If your personal account is under a private address and the invitation went to a different work address, that condition isn't met. Second, the move isn't complete: not everything from your personal account carries over.